The `claude-code-config` directory in Anthropic's GitHub repository anthropics/cwc-long-running-agents holds example implementations of the primitives, or basic mechanisms, for long-running agents, written as native Claude Code hooks. Inside it is a `.claude/` folder that a developer copies into their own project. That folder is offered as a starting point rather than a finished setup, and its file paths and matching rules are meant to be adapted to fit the project that receives it.